Rosa runs a small bicycle repair shop. She already works in Claude during the day, and she wonders whether she can tell customers that their bikes are ready by texting their phones from there. Some of her customers prefer ordinary text messages, and others use Viber.

The Claude Marketplace has a listing for this: Infobip Message. It lets users send SMS, RCS, MMS, and Viber messages through Infobip in Claude. Those four names are the messaging channels that the plugin covers, and Infobip is the service that the messages go through.

To set it up, Rosa opens the Infobip Message page at claude.com/marketplace/plugins/infobip-message and chooses "Add to Claude", a link that opens in a new tab.